# Case study: two agents, one of which needs the web

A developer using Claude Managed Agents from TypeScript plans two agents. The first is an open-ended coding helper. The second has a narrow brief: search the web for changelogs of a project's dependencies, fetch those pages and summarize them.

**The coding helper.** General-purpose and open-ended jobs keep `web_fetch` and `web_search` off. This `tools` entry enables the agent toolset by default and disables those two tools by name:

```typescript
{
  type: "agent_toolset_20260401",
  default_config: { enabled: true, permission_policy: { type: "auto" } },
  configs: [
    { name: "web_fetch", enabled: false },
    { name: "web_search", enabled: false },
  ],
}
```

**The changelog agent.** Here the job description itself requires the web, which is the only condition that justifies switching the tools on. The change is confined to the named entries in `configs`:

```typescript
const agent = await client.beta.agents.create(
  {
    name: "Changelog Reader",
    model: "claude-opus-5-6",
    tools: [
      {
        type: "agent_toolset_20260401",
        default_config: { enabled: true, permission_policy: { type: "auto" } },
        configs: [
          { name: "web_fetch", enabled: true },
          { name: "web_search", enabled: true },
        ],
      },
    ],
  },
);
```

**What both agents share.** Each sets `permission_policy: { type: "auto" }`, under which a tool call can pause and wait for approval. The application's loop over the session's event stream supplies the answer. If the developer later schedules the changelog agent to run with nobody watching, that loop must reply `deny` to a paused call. A loop that replies `allow` to every pause is unacceptable for either agent.